**Why an EKS pod needs a second token for the Claude API**

An EKS pod using projected tokens for Workload Identity Federation with the Claude API must project its own token, with `audience: https://api.anthropic.com`, at a dedicated mount path. The token that appears automatically has a different audience, `sts.amazonaws.com`, because it exists for assuming an AWS role and calling AWS APIs. The EKS pod identity webhook adds it after seeing the `eks.amazonaws.com/role-arn` annotation. That AWS-only credential is the IRSA (IAM roles for service accounts) token, located through `AWS_WEB_IDENTITY_TOKEN_FILE`.